A 400 error can appear in the middle of a Claude Messages API conversation when an application returns `thinking` blocks to a model with preserved thinking after changing something it already sent. An edited system prompt, a different tool list or a rewritten earlier message can each lead to it. To avoid this cause, leave a sent request's `system`, `tools` and messages as they were until the conversation is over.